**Claude Science sessions in the local session list**

`GET /v1/compliance/apps/sessions/local`, the Compliance API endpoint that lists sessions on users' machines for Claude Enterprise organizations, can return more Claude Science sessions than the user's own conversations. The desktop app's background work, such as naming a conversation, can be listed as separate sessions. On newer app versions, that work includes the reviewer and delegation tracks. On older versions, some of it appears as extra messages inside the conversation's own transcript. A conversation that continues across some app updates appears as two sessions. All of these behaviors are expected.